**Q: Printing `message.content` in Python doesn't give me a plain string from Claude in Amazon Bedrock. How do I get at the words?**

`message.content` holds content blocks, and each block has a `type`. The reply text lives on blocks whose type is `"text"`, so pick the first one and read its `text` attribute. For the `bedrock-mantle` endpoint, install the Python SDK with its Bedrock extra:

```bash
pip install -U "anthropic[bedrock]"
```

Then import `AnthropicBedrockMantle` from `anthropic` and give it a region through `aws_region`:

```python
from anthropic import AnthropicBedrockMantle

client = AnthropicBedrockMantle(aws_region="us-east-1")

message = client.messages.create(
    model="anthropic.claude-opus-5-5",
    max_tokens=1024,
    messages=[{"role": "user", "content": "Name three prime numbers."}],
)

print(next(block.text for block in message.content if block.type == "text"))
```

The last line does the extraction you were missing.